**Before I reuse a response `id` on a thread with `fallbacks` enabled, what order should my checks run in?**

For a Claude API message thread (beta) that uses server-side fallback, inspect `stop_reason` first. Both `"refusal"` and `"schema_enforcement_failed"` have their own recovery, which starts a new thread unless the refused response holds a `compaction` block. If neither value appears, scan `usage.iterations` for a `fallback_message` entry. When streaming, take that from the final `message_delta` event. An entry means a fallback model wrote the response, which the API didn't store, so your next request is a create with the full conversation. With no entry, continue normally:

```json
"thread": {"type": "continue", "previous_message_id": "<previous id>"}
```